**Monitoring and incident data for @claude**

Finding out who is on call, or looking at incidents, schedules, escalation policies and services, is what the pagerduty plugin lets @claude (Claude Tag) do. For issues, events, projects, releases and stats in Sentry, the agent uses the sentry plugin. Datasource queries, dashboards, alerting, annotations and folders are reached through grafana. Logs, metrics, traces, monitors, dashboards, SLOs, events and incidents in Datadog are reached through datadog. These four monitoring and incident plugins are included in Anthropic's claude-tag-plugins repository.